A third-grade teacher has students reading at very different levels. He wants a brand-new lesson on a vocabulary topic, with handouts pitched at three levels, and he wonders whether that means two jobs: building the lesson, then adapting it.

Under Anthropic's `k12-lesson-plan-creation` skill it is one job. The skill's description says that a new lesson asking for differentiated, tiered or leveled materials "is still ONE planning request". The skill produces those leveled materials inside the lesson package, and `k12-lesson-differentiation` should not also be invoked. What separates the two skills is whether the lesson already exists. `k12-lesson-differentiation` adapts a lesson that the teacher already has, while `k12-lesson-plan-creation` handles new instructional content. His vocabulary lesson hasn't been written yet, so the planning skill covers both the lesson and its tiers.